**Reference card: append-only substitutes for common history edits (Claude Fable 5.1, Python SDK)**

The Claude API passes a thinking block only while the system prompt, the tool list and every earlier message are unchanged. This is called the prefix check, and failing it might or might not return a 400 error. The working rule for Claude Fable 5.1 is to append assistant turns exactly as returned, thinking blocks included, and never edit what came before.

| Goal | Edit to avoid | Append-only substitute |
|---|---|---|
| Remind the model each turn | Inject a reminder, remove it later | Turn-scoped system message |
| Change instructions or tools | Rewrite `system` or `tools` | Mid-conversation system message |
| Shorten a long session | Summarize older turns in place | Server-side compaction or context editing |

Injecting and removing reminders, summarizing in place and changing the system prompt mid-session all fail the prefix check, and they invalidate the prompt cache from the changed point onward.

A turn-scoped system message is a `role: "system"` entry in `messages` with `clear_at: "next_user_message"`. The feature is in beta, so requests need `betas=["mid-conversation-system-clear-at-2026-08-21"]` on `client.beta.messages.create`. In a tool loop the history grows like this, where `response` is the last API response, `tool_results` is the list of `tool_result` blocks and `reminder` is the reminder text:

```python
messages.append({"role": "assistant", "content": response.content})
messages.append({"role": "user", "content": tool_results})
messages.append(
    {"role": "system", "content": reminder, "clear_at": "next_user_message"}
)
```

Leave earlier copies of the reminder in the array. The API clears them once a later user message exists, after which the model doesn't see them and they cost no input tokens. Deleting them would itself be an edit to earlier turns.